**Q: Even if a model writes the fix for a scanner finding, a developer still has to review it, correct? So where's the saving?**

Correct. Anthropic's article "Preparing your security program for AI-accelerated offense" says a frontier model can usually propose a patch when static application security testing (SAST) or a scanner produces a finding, and that this does not remove the need for review. The saving comes from a changed task. The developer's job moves from "understand the bug and write a fix" to "verify a proposed fix is correct," which Anthropic says is faster. Memory-safe migration works the same way: large language models can port a self-contained C module to Rust with tests, and a reviewer can validate the equivalence rather than writing the whole thing from scratch.